**Our gateway uses exactly the same model names as the Claude API. Surely I can skip those lines in `model_map`?**

You still need them. Under the `gateway` provider, a self-hosted Claude Managed Agents server refuses any model that has no entry in `inference.gateway.model_map`. The map pairs each model ID that an agent can name with the ID that the gateway expects. When the two match, write the same ID on both sides and quote the value:

```yaml
model_map:
  claude-opus-5-6: "claude-opus-5-6"
  claude-sonnet-5: "claude-sonnet-5"
```

With only these two lines, agents on `claude-opus-5-6` and `claude-sonnet-5` are covered, and an agent that names any other model is refused until you add its entry.